SOQL, the query language used for Salesforce reads, covers two kinds of relationship in a single read, according to the Salesforce reference of the `crm-autopilot` skill in Anthropic's small-business plugin. The first is a parent lookup (contact → account, opportunity → account). The second is one level of child subquery, such as an opportunity's contact roles:

```sql
SELECT Id, (SELECT ContactId, Role FROM OpportunityContactRoles) FROM Opportunity WHERE Id = ...
```

Arbitrary joins cannot be done in one read. Anything wider takes two reads, and the skill's report says so.